**Q: When Claude reviews my eval with the eval-audit-and-sweep skill, what checklist is it working from?**

It works from `references/audit.md`, the file that the eval-audit-and-sweep skill in anthropics/cwc-workshops tells Claude to read before acting on Phase 1, the audit phase. That file is a health-check checklist with four areas: task design, harness design, metrics hygiene and grader design. The grader design area includes LLM-judge biases, which matter when a language model does the scoring. Besides the checklist, `references/audit.md` covers how to report findings, and the skill asks for measured, non-dogmatic language. The file sits under `.claude/skills/eval-audit-and-sweep/` in the repository's `rightmodel` folder.